Subagents on the Claude API are separate requests that each handle one piece of a larger agent task. Each has its own context and returns only its finding. When the subtasks are independent, the application can run the subagents concurrently. The task's wait then equals that of the slowest piece instead of the sum of all the pieces.